**The spec draft Cowork gave me is decent but doesn't read like our team's, and I'm not sure which parts to double-check. Any tips?**

Two practices help. For structure and voice, find an example spec you like and drop it into the working folder, the folder on your machine that Claude Cowork reads your threads, notes and screenshots from. Claude matches that example's structure and voice. For knowing what to check, add this line to your prompt:

```
flag anything you're not confident about
```

The flagged items show you where to look first when you review the design spec draft. The two practices address different problems, and you can use both on the same draft.